When does the stopwatch start, and which network carries the traffic? For a Claude API lever whose whole benefit is a smaller upload, a wrong answer to either question hides the result. The timer must begin before the request leaves, and the run must use the same uplink that production does. Otherwise the measurement skips the very interval being shortened. The lever at stake is the message thread, which lets calls after the first send only new messages.